When a wrong answer costs more than one extra round of generation, adding a checking agent is effective in Anthropic's account, provided quality is critical and the criteria for judging the output can be stated explicitly. Fact-checking, rubric-based grading and compliance verification are among Anthropic's examples. So is code generation, with one agent writing the code while a second writes the tests and runs them. For such work, Anthropic's April 2026 article on multi-agent coordination recommends the generator-verifier pattern.